**Q: Do the skills we provision for our Claude organization show up in Claude Code too? If so, can I stop that?**

They do. On Team and Enterprise plans, skills that an owner provisions through Organization settings > Plugins & skills also load in Claude Code for users who sign in with their Claude account.

To prevent the sync, set `syncClaudeAiSkills` to `false` in Claude Code managed settings:

```json
{
  "syncClaudeAiSkills": false
}
```

This setting lives in Claude Code's managed settings rather than on the Plugins & skills page of the Claude organization settings, and with it set to `false`, skills stop syncing to Claude Code.